**My understanding is that a self-hosted environment in Claude Managed Agents is basically a queue that my own machines pull work from. Is that right, and is it still true now that the examples are in claude-quickstarts?**

Yes on both counts. In the Claude Managed Agents self-hosted sandboxes examples, a self-hosted environment is a work queue, and your own compute claims sessions from it. A session is the unit in which an agent runs, persisting files, tool state and conversation across turns.

That shape stayed the same when the examples moved from anthropics/claude-cookbooks to anthropics/claude-quickstarts. The move changed details such as directory names, how the agent and environment are created, and the minimum SDK version, but the queue model carried over intact.